**We have our personas from Claude. How do I figure out which one is worth investing in?**

Keep the conversation going and ask Claude directly. A good follow-up is: "Which segment represents the biggest revenue opportunity if we optimized the product experience for them? Walk through what we'd need to change." This moves the persona analysis toward product decisions. Claude can identify which customer segment to focus on and lay out the specific product changes that would improve that group's experience and increase the value those customers get from the product.